Yusuf is scheduling a Claude Desktop upgrade for a construction company's site offices. His MDM profile holds only a few update and restart settings, and he suspects that forgotten values are sitting in users' own settings from early experiments.

His profile sets only app-behavior keys, the kind that control things like updates, restarts and proxies without managing the whole configuration. Before Claude Desktop 18.19841.0, setting any key in the main group of these made the app ignore other sources for the whole group. From 18.19841.0, a value that earlier versions ignored can apply from the first launch after the update.

Before updating, Yusuf checks what the local configuration, the bootstrap server (if one delivers configuration) and the Enterprise Admin Console set for the app-behavior keys that his profile leaves out. To stop every other source from changing a key, he sets that key in the profile.